# Pairing session: why the stream line comes before the message line

*Two developers are wiring a C# service to Claude Managed Agents, whose beta methods sit under `client.Beta`.*

**Mira:** I called `client.Beta.Sessions.Events.StreamStreaming` first, then sent my message, then started the loop. Isn't that opening before sending?

**Tomas:** Only on paper. The plain method holds off connecting until something reads from it, so your connection really began at the loop, after the message had gone out.

**Mira:** And the stream doesn't catch me up?

**Tomas:** No. It delivers later events only. Go through `WithRawResponse` and await it, then send, then enumerate:

```csharp
using Anthropic.Models.Beta.Sessions.Events;

var events = client.Beta.Sessions.Events;
Task Send(BetaManagedAgentsEventParams e) => events.Send(session.ID, new() { Events = [e] });

using var stream = await events.WithRawResponse.StreamStreaming(session.ID);
await Send(new BetaManagedAgentsUserMessageEventParams
{
    Content = [new BetaManagedAgentsTextBlock { Text = "List the largest files in the project" }],
});
await foreach (var e in stream.Enumerate())
{
    // handle e.Value
}
```

**Mira:** Why is `Send` typed as `BetaManagedAgentsEventParams` when I'm only sending a message?

**Tomas:** You'll reuse it inside the loop. The stream is what you read, and `events.Send` is how you talk back. A user message, a tool confirmation and a custom tool result all go in that `Events` list with the session's ID, so one helper covers the three.

**Mira:** Then the order is open, send, read, and the first step has to be the raw-response one.

**Tomas:** Right, and the `using var` disposes of the stream when the scope ends.